Midway through a quote, a customer service rep notices that the request line lists a newer drawing revision than the one the part breakdown was read from. She asks whether pricing can continue with a note attached.

Pricing blocks. In the claude-for-manufacturing plugin, each geometry estimate (the internal record of stock, features and operations for one line) states the revision its features were read from:

```yaml
drawing_revision_priced_to: "2"
```

The `quote-build` skill compares that value with the `revision` on the matching line of the intake form, the structured record of the customer's inquiry. When the two differ, `quote-build` blocks, because the estimate was built to another revision. The work returns to step 7 of `rfq-to-quote`, the design step that emits the geometry estimate.